`ip_allowlist_version_mismatch` and `ip_allowlist_busy` are the two 409 codes of the IP allowlist endpoints in the Claude Admin API (beta), and they have different fixes. The first means the `ip_ranges_version` you sent doesn't match the stored list: read the list, apply your change to it, and send it again. The second means another change to the organization was in progress: wait a few seconds and resend the request.